**Minimum anthropic-sdk-java version for Claude Opus 4.5?**

Support for Claude Opus 4.5 came to the Anthropic Java SDK in version 2.12.0, released on 2026-01-29. That one API update covered several other features too: Effort, advanced tool use features, Autocompaction and Computer Use v5. If your project is pinned to 2.11.0 (2025-11-14) or an earlier release, it predates all five additions, and 2.12.0 is the version to reach. Note that Claude Opus 4.6 was not part of 2.12.0; it followed in 2.13.0 on 2026-02-05.